# How to run a DCF valuation with the `creating-financial-models` skill

`creating-financial-models` is a custom skill in Anthropic's claude-cookbooks repository. One of its capabilities is discounted cash flow (DCF) analysis. These steps follow what the skill asks for and what it returns.

**1. Gather the inputs.** The skill lists seven requirements:
- historical financial statements covering 3-5 years
- revenue growth assumptions
- operating margin projections
- capital expenditure forecasts
- working capital requirements
- a terminal growth rate or an exit multiple
- the components of the discount rate: risk-free rate, beta and market premium

**2. Make the request.** The skill's own example prompt is "Build a DCF model for this technology company using the attached financials".

**3. Know what gets calculated.** The skill builds complete DCF models with multiple growth scenarios and determines the weighted average cost of capital (WACC). It calculates terminal value with two methods, perpetuity growth and exit multiple, and it generates both enterprise and equity valuations.

**4. Collect the output.** Expect complete financial projections, free cash flow calculations, the terminal value computation, a summary of enterprise and equity value, and the valuation multiples that the result implies. The full model is delivered as an Excel workbook.

**5. Hold the result against the skill's valuation principles.** There are five: triangulate with multiple valuation methods, apply appropriate risk adjustments, consider market comparables, validate against trading multiples, and document key assumptions clearly.